The three science worksheets of Anthropic's `k12-lesson-differentiation` skill have the ids `worksheet_group_a`, `worksheet_group_b` and `worksheet_group_c`. None of them contains teacher notes, look-fors or rationale. Four elements are pulled from `shared`, the content common to all tiers, so that they are identical across tiers by construction: the vocabulary, the CER (Claim / Evidence / Reasoning) sentence supports, the "If you finish early" anchor task and the reflective prompt, which asks "What are you still wondering about?"